**Q: I just installed the litigation-legal plugin from Anthropic's claude-for-legal repo. Is there some kind of setup step I should run first?**

Yes, run `/cold-start-interview`. It invokes the `cold-start-interview` skill, the setup interview for the litigation-legal plugin in the GitHub repository anthropics/claude-for-legal. The interview captures your risk calibration, your dispute landscape and your house style, then writes them into a practice profile, a CLAUDE.md file that the plugin's other skills read.

A fresh install is the obvious time to use it, but there are two other occasions. You can run it when you want to set up or redo the practice profile, and you can use it to re-check which integrations are available.

```
/cold-start-interview
```